**Six tools for keyword research in Claude**

For keyword research from within Claude, one marketplace plugin lists six tools under a shared prefix. Two have volume in their names: `keywords-explorer-volume-by-country` and `keywords-explorer-volume-history`. Another three are named for terms and suggestions: `keywords-explorer-matching-terms`, `keywords-explorer-related-terms` and `keywords-explorer-search-suggestions`. The sixth is `keywords-explorer-overview`. This set is the Keywords Explorer group of the Ahrefs plugin for Claude.